**Briefing: Print.com in Claude**

*What it is.* Print.com runs an online-print platform, and its Print.com connector makes that platform usable from within Claude. The publisher is Print.com BV, and the listing appears on the Claude marketplace.

*What a user can do.* Through natural conversation, and without leaving Claude, a user can browse the catalogue, configure print products, price them, get shipping estimates and manage Print.com orders.

*The pricing claim.* Print.com states that pricing through the connector is real-time and exact. A price applies to a specific product configuration, and the company says that one can be obtained for any such configuration. The stated purpose is that quotes are accurate before the user commits.

*The tools.* Eight tools come with the connector:

1. `get_orders`
2. `get_product_accessories`
3. `get_product_info`
4. `get_product_presets`
5. `get_product_price`
6. `get_product_share_url`
7. `get_shipping_possibilities`
8. `list_products`

Their names cover orders, accessories, product information, presets, price, share links, shipping possibilities and the product list. Print.com presents all of these capabilities as reachable through conversation, so a user who wants a quote describes the product and its configuration to Claude and asks what it would cost.